# Design note: recording auto mode denials to tune configuration

**Goal.** Our team uses Claude Code in auto mode, where a classifier reviews tool calls and blocks those it judges unsafe. We want the exact input of denials so that we can decide what to add to our settings.

**Capture.** Reading denials by hand is possible on the **Recently blocked** tab of `/permissions` in the terminal, or in the conversation, with `Ctrl+O` opening the transcript viewer for shortened or folded calls. For programmatic capture, Claude Code offers the `PermissionDenied` hook, which receives the denied input as `tool_input`. We will record that field.

**Parsing `reason`.** On-screen notices contain the words `Auto mode:`, but the hook's `reason` has no such prefix. The parser should also expect text such as `Blocked by classifier` rather than `No reason provided`.

**Separating two kinds of block.** Some calls are blocked without any verdict. The conversation marks them with a dim `Not run · auto mode's check had no usable answer` row, or with a classifier error such as `Auto mode could not evaluate this action`. They have no row on **Recently blocked** and can't be approved there. For a `Not run` row, `Ctrl+O` reveals the full message. Otherwise, a `Blocked by auto mode` line reflects a judgment that the call was unsafe.

**Acting on judged denials.** Each one gets one of three responses:

- Destinations needed throughout a task, such as our package registry, internal domains and repository host, go into `autoMode.environment`, the list of trusted infrastructure.
- Commands we want permitted from now on get an `allow` rule.
- Intended one-off actions need no configuration; the engineer states the intent in the next message and lets Claude retry.